Conversation history sent to Claude Opus 5.6 (`claude-opus-5-6`) is subject to a condition: when a Messages API request sends thinking blocks back, the earlier turns must be kept unchanged. Thinking blocks are the `thinking` content blocks that the model returned in previous responses. A request that includes them alongside edited earlier turns can get a 400 error. The rule holds for every model that the code might be migrating from, Claude Opus 5.5 included.